**Q: Experienced Go dev here. What are the signatures and routes for reading, updating and listing plugin marketplaces in anthropic-sdk-go?**

All three are beta methods on `client.Beta.Organization.PluginMarketplaces` in the Anthropic Go SDK. `Get` sends GET and `Update` sends POST to /v1/organizations/plugin_marketplaces/{marketplace_id}. Each takes a context, the marketplace ID string and its own params type, and each returns `*anthropic.BetaPluginMarketplace`. `List` has no ID argument. It calls GET /v1/organizations/plugin_marketplaces and returns the cursor-paginated `*pagination.PageCursor[anthropic.BetaPluginMarketplace]`.

```go
// getParams:    anthropic.BetaOrganizationPluginMarketplaceGetParams
// updateParams: anthropic.BetaOrganizationPluginMarketplaceUpdateParams
// listParams:   anthropic.BetaOrganizationPluginMarketplaceListParams
m, err := client.Beta.Organization.PluginMarketplaces.Get(ctx, marketplaceID, getParams)
m, err = client.Beta.Organization.PluginMarketplaces.Update(ctx, marketplaceID, updateParams)
page, err := client.Beta.Organization.PluginMarketplaces.List(ctx, listParams)
```